**Q: Wasn't Graph the first thing LaunchNotes built with Claude?**

No, the order was the reverse. LaunchNotes began using Claude in its core product announcements platform, and after seeing the impact there it chose Claude for Graph, its developer productivity product for engineering teams. CEO Tyler Davis said in Anthropic's case study: "Without Claude, we might not have felt confident enough to take the bet on Graph." He noted that having a platform the engineering team already knew "made all the difference," and added: "Claude has literally enabled us, as a business, to attack an entirely new market opportunity."